Two data engineers disagree during review. One added a description file to their small Claude Code plugin out of habit, and the other asks what would ever make such a file necessary, since the plugin loaded without it.

The file in question is the manifest, `.claude-plugin/plugin.json`. Claude Code treats it as optional, and there are four reasons to write one:

- The plugin should carry metadata, such as a `version`, `description` or `author`.
- A component lives outside its default directory, for example skills kept in `./extra-skills/`.
- The plugin needs `userConfig`, the values Claude Code prompts the user for.
- A component is defined inline, such as a command whose text sits in the manifest under `content`.

If their plugin needs none of these, Claude Code finds its components in the standard layout and the engineers can leave the manifest out.